**Bug postmortem: a Python streaming client that dropped every Claude progress update**

**Context.** A terminal app streams `claude-opus-5-5` responses from the Claude API. It sets thinking `display: "updates"` and sends the `thinking-display-updates-2026-08-18` beta so that it can print progress updates, Claude's notes between tool calls. Under that combination, text in a `thinking` block always means an update. The team had ruled out `"summarized"`, where updates have text but cannot be told from reasoning.

**Symptom.** No update was ever printed.

**Cause.** The client classified blocks at `content_block_start` and ignored those without text. A streamed update opens with empty `thinking` and `signature` strings. Its text follows in `thinking_delta` events, after which come a `signature_delta` and `content_block_stop`. Only then does the tool call's block start.

**Fix.** The decision now waits for a delta with text:

```python
def on_event(event, notes):
    if event["type"] == "content_block_delta":
        delta = event["delta"]
        if delta["type"] == "thinking_delta" and delta["thinking"]:
            i = event["index"]
            notes[i] = notes.get(i, "") + delta["thinking"]
    elif event["type"] == "content_block_stop":
        text = notes.pop(event["index"], "")
        if text:
            print(text)
```

**Follow-up changes.**

- Blocks that close without text print nothing. Empty update blocks are possible with every `display` value, and they are what the default, `"omitted"`, returns on supported models.
- A "stalled" warning was relaxed, because several seconds of silence ahead of an update is ordinary.
- An assertion that each tool call has a note was deleted. An update sits after any reasoning block and just ahead of its `tool_use` or `server_tool_use` block, never more than 1 per call, and Claude can leave any of them out.